**Reviewing a pull request for our Claude API federation config, and it's full of opaque IDs. Can I spot one pasted into the wrong field?**

Yes, the prefix tells you the resource type in Workload Identity Federation:

- `fdis_...` is a federation issuer, and it goes in a rule's `issuer_id`.
- `fdrl_...` is a federation rule, used in the Kubernetes pod's `ANTHROPIC_FEDERATION_RULE_ID`.
- `svac_...` is an Anthropic service account, used in the rule's `service_account_id` and in `ANTHROPIC_SERVICE_ACCOUNT_ID`.
- `wrkspc_...` is a workspace, used in the rule's `workspace_id` and in `ANTHROPIC_WORKSPACE_ID`.

The organization ID looks different. `ANTHROPIC_ORGANIZATION_ID` is written as a UUID, in the shape `00000000-0000-0000-0000-000000000000`. Read `fdis_` and `fdrl_` carefully, since they share their first two letters.